Before Claude builds anything new in a brand new context window of a multi-window task, it can be told to check its directory, read the saved state, and exercise the existing code. The matching example prompts are "Call pwd; you can only read and write files in this directory," then "Review progress.txt, tests.json, and the git logs," and "Manually run through a fundamental integration test before moving on to implementing new features." Spelling out these steps is what being prescriptive about a fresh start means.